**`seats` in a Claude Approvals verdict**

`seats` is a field of the `verdict` map on a rule in the Claude Approvals policy file, `.claude/approvals.yml`. It states how many accounts the rule requires for a pull request, and the author can be one of them. The value is either a number from `0` to `16` or a list of up to eight sets, where each set names a count and the accounts that fill it.

```yaml
verdict: { claude: comments, seats: 2 }
```

This verdict requires two accounts, and the pull request's author can count as one.